# Reading the numbers in Anthropic's You.com customer story

Anthropic's customer story on You.com, a research and productivity platform that uses large language models (LLMs) including Claude, gives three headline figures. Each measures something different.

**1000% revenue increase.** This figure appears twice. It is first listed among You.com's advances "over the last year," meaning the year before the story. Later the story describes revenue "soaring by 1000% since January," without naming the year. The cause it offers is partial and covers more than one model: all-in-one access to the latest and most powerful LLMs, including Claude, "helped fuel" the growth.

**1 billion lifetime queries.** The count is cumulative. You.com reached the milestone during the year before the story, but the total covers the platform's lifetime.

**15% increase in productivity.** This number was reported by You.com's users. The story gives it alongside an alternative expression, nearly 1 day of work saved per week.

One further claim about time is a quotation, not a metric. Discussing You.com's commitment to a user-centric, ad-free experience, CTO Bryan McCann said, "Users accomplish tasks in minutes that used to take hours of searching and scrolling." According to the story, this shift drives satisfaction and positions You.com as a trusted, efficient alternative in search and productivity.